**Permission denied copying `agent-identity` to the new release**

*Docker Compose upgrade of self-hosted Claude Managed Agents. The directory is owned by root. What's the right way to copy it, and is the copy the only step?*

Use `cp -a`, and put `sudo` in front because root owns the directory. The destination is the new Compose directory. `agent-identity` holds the key that signs agent tokens.

A second step follows the copy. The `volumes:` edit that you made for agent identity has to be repeated in the new `docker-compose.yml`.

Both steps recur at every upgrade of a Docker Compose deployment that uses agent identity, so add them to your standing procedure. Unless an instruction says otherwise, do them while the old release is still running.